No one gets added as a member of the default workspace on Claude Platform, since it keeps no member list. Creating a personal Developer API key or a legacy workspace key there is therefore open to people by their organization role. A personal key that spans several workspaces, one scoped to the organization, is open to the same people. In both cases the roles in question are organization developer and organization admin.